**Q: Do I have to call the skills analytics endpoint once per day and stitch the results together to get a monthly view?**

No. On `GET /v1/organizations/analytics/skills`, the Claude API's beta Get Skill Usage endpoint, send `starting_date` to open a date range. That switches on rollup mode, in which each entity gets one row aggregated over the whole range.

`starting_date` is a UTC date in YYYY-MM-DD format. It is inclusive and can be no earlier than 2026-01-01. It replaces the single-day `date` parameter, so leave `date` out. This request covers February 2026, because `ending_date` is exclusive:

```
GET /v1/organizations/analytics/skills?starting_date=2026-02-01&ending_date=2026-03-01
```

You need a Claude Enterprise plan and an API key with the `read:analytics` scope.